The collector at Mei's engineering consultancy turns away any request without a bearer token. She manages the firm's laptops and needs Claude Desktop on third-party (3P) to authenticate when it exports session activity to that OpenTelemetry collector.

One option made for credentials is `otlpHeadersHelper`. Mei places a script on each device and sets the key to the script's full path. The script has to print the headers as a JSON object, for example:

```json
{"Authorization":"Bearer <token>"}
```

She should not put the token in `otlpHeaders`, since the app treats that key as routing settings and doesn't encrypt its value on the device. The other key for credentials is `otlpAuthMode`. Set to `inference-credential`, it sends the user's own inference bearer token, and it suits only a collector that her firm operates.